A backend developer at a training company has been asked to connect an internal portal to the company's video library on Zoom. She wants one list of every available call before she starts designing, and she would rather not click through operation pages one at a time.

The Zoom plugin, a partner-built Claude plugin in Anthropic's knowledge-work-plugins GitHub repository, carries such a list. Inside its rest-api skill is a reference file, `references/video-management.md`, described as the authoritative endpoint inventory for the Zoom Video Management API. An endpoint inventory is a table of HTTP methods, paths, summaries and operation IDs. The file mirrors the official Zoom API Hub OpenAPI document for this product area, so its entries follow what Zoom publishes. Its full path in the repository is `partner-built/zoom-plugin/skills/rest-api/references/video-management.md`.